A candle maker launched four new scents nine days ago and wants to know exactly when each one will run out. She asks Claude for a date for every product, new ones included.

Claude is told not to make those figures up. The restock skill in Anthropic's Small Business plugin instructs it: "Do not invent a velocity, a lead time, or a stockout date." Velocity is how fast an item sells, lead time is how long a supplier takes to deliver, and the stockout date is when stock runs out.

Where there is too little sales history, the skill has Claude report that by SKU, the individual stock item. If the candle maker's new scents lack enough history, each of them is named as such and gets no guessed number, while items with enough history get their figures.